**Running tools until Claude answers, in Python**

To carry a Claude API conversation through any number of tool rounds, repeat five steps: call Claude with the tool schema, save the reply, print its text, stop if no tool was requested, and otherwise execute the tools and save their results. A `while True` loop built on helpers that you define yourself (`chat`, `add_assistant_message`, `text_from_message`, `run_tools`, `add_user_message`) does this. Wrapped up and returning the updated history, it becomes `run_conversation`.

```python
def run_conversation(messages):
    while True:
        response = chat(messages, tools=[get_current_datetime_schema])
        add_assistant_message(messages, response)
        print(text_from_message(response))
        if response.stop_reason != "tool_use":
            break
        tool_results = run_tools(response)
        add_user_message(messages, tool_results)
    return messages
```